**I inherited a file-editing bot built on Claude Opus 4.1. Besides the common changes, what's unique to jumping from that model to Claude Opus 5.6?**

Two items in a Messages API migration are specific to Claude Opus 4.1 as the starting model.

The first concerns the text editor tool. Find out which version the bot uses, and update it if it's an earlier one. That edit touches `tools`, so introduce it in new conversations, because a running conversation might require dropping the failing blocks.

The second is a stop reason. Wherever the bot reads `stop_reason` on a response, add handling for the value `model_context_window_exceeded`.

These come on top of the steps shared with other older models, such as removing prefill and sampling parameters.